Four rules govern the `name` of an Agent Skill, a required field in the YAML frontmatter of the Skill's main file, `SKILL.md`. The value can be at most 64 characters long. It may use lowercase letters, numbers and hyphens, and no other characters. It cannot include XML tags. Finally, the reserved words `anthropic` and `claude` cannot appear in it. A value such as `managing-databases` satisfies all four rules, while `claude-tools` breaks the last one even though every character in it is permitted.